Accelerating drug discovery and de-risking clinical trials are the two goals that Owkin gives for the biology-focused AI agents it builds, according to its own listing. Users who want to interact with AI agents made for biology can find this offering in the Claude marketplace, where it appears as the Owkin plugin at claude.com/marketplace/plugins/owkin.